Advanced Research is a mode of Claude's Research capability that Anthropic announced on May 1, 2025. It is available when the user toggles on the Research button. Claude then breaks the request into smaller parts and investigates each one deeply, drawing on hundreds of internal and external sources, before it compiles a comprehensive report.